**Q: Our integration has always pulled `id` from the response when we delete a Claude project document via the Compliance API. That's still the right field, isn't it?**

Not anymore. The `id` field in the response of the Delete project document endpoint (`DELETE /v1/compliance/apps/projects/documents/{document_id}`) is deprecated, and code should read `claude_project_document_id` instead. Switching is simple because the two fields always have the same value: the ID of the project document that was deleted. Both appear in the example 200 response:

```json
{
  "id": "id",
  "claude_project_document_id": "claude_project_document_id",
  "type": "claude_project_document_deleted"
}
```

Update your parser to take `claude_project_document_id`, and the value your integration receives stays the same.